YMCA South Australia began using Claude organically. One team member started using it personally, the value became clear quickly, and the use cases expanded. The nonprofit later moved to Claude for Nonprofits, a step that represented a commitment to consolidating on one tool across the organization. Consolidation reduced overhead for security, compliance and billing, and it created a cohort of users learning together.